A finance operations lead at a software company keeps hearing coworkers say they want to ask questions of sales and business numbers in plain language, and she wonders what the warehouse has to look like before an AI tool can be pointed at it.

Cyera, the AI security company, offers one worked example. In a Q&A on claude.com, Steve Klementowski, Cyera's VP of AI, said the company's data engineering team built a semantic layer over its go-to-market and enterprise data in Snowflake and connected it directly to Claude. He put the size at 30 or 40 tables and described them as "all very well defined and documented." He credited the layer to what he called a very strong data engineering team. According to Klementowski, everyone at Cyera is now doing self-service analytics.